**My retry logic worries me. Could a rejected create request leave a half-seeded Claude Managed Agents session running the first few events?**

It can't. Claude Managed Agents (beta) validates `initial_events`, the events you attach when creating a session, on an all-or-nothing basis. Either every event passes and the session is created with the full list, or the whole request is rejected and no session exists.

Suppose you send four `user.message` events followed by a `user.define_outcome` event that lacks its `rubric`. The request fails with status 400, and the four valid messages are not stored in some partial session, because none was created. After a validation failure like that, correct the offending event and send the complete create request again, including the events that were valid the first time.